**My team uses pnpm. I assume `/new-sdk-app` locks a TypeScript project into npm, since its setup commands are written with npm?**

That assumption is mistaken. Tooling is the fifth question that the `/new-sdk-app` command, from the agent-sdk-dev plugin in Anthropic's claude-plugins-official repository, has Claude raise before it creates a Claude Agent SDK application. Claude is supposed to tell you which tools it plans to use and confirm that they are the ones you want. The command itself gives the example of a user who may prefer pnpm or bun over npm.

Claude is then instructed to respect your preferences when it carries out the setup, so you can name pnpm at that step.